The Claude Code GitHub repository, at https://github.com/anthropics/claude-code, is the place to check for known issues with Claude Code. Look there when you hit a problem that the usual troubleshooting steps don't cover. A separate option for questions about what Claude can do is to ask Claude directly about its capabilities and features.